**Five printer states, three allowed labels**

The slicing service behind a 3D-printing shop reports queued, slicing, done, jammed, and cancelled. Mei wants to pass those words straight into the tool results that her agent sends to Claude.

A `tool_result` block in the Claude API has a `status` field with exactly three values, so her five states need a mapping:

| Value | Meaning |
| --- | --- |
| `running` | The call is still running and accepts more results. |
| `completed` | The call has ended. |
| `failed` | The call has ended with an error. |

Mei maps queued and slicing to `running`, done to `completed`, and jammed to `failed`, and she keeps the service's own wording in `content`. A cancelled job has ended, so it gets one of the two ending values. For a finished job she can also omit the field, because a block with neither `status` nor `is_error` means the same as `completed`.